**The `"source"` field in a Bedrock `"document"` object**

`"source"` is the required field of the `"document"` object that contains the PDF file's bytes when a document is sent to Claude on Amazon Bedrock. Its value is a nested object with a `"bytes"` key, written in Python as `"source": {"bytes": file_bytes}`, where `file_bytes` is the PDF read as binary data. The full object looks like this:

```python
{"document": {"format": "pdf", "name": "earth", "source": {"bytes": file_bytes}}}
```